The CKEditor plugin is an entry in the Claude plugin marketplace on claude.com. Its job is to help install, configure and integrate CKEditor 5, a rich-text editor, in any JavaScript project. Both editions of CKEditor 5 fall within its scope: the free edition and the premium one. A developer works with it by asking Claude for help with a CKEditor task.